No one has to add certain members to a Claude Platform workspace, because their organization role already grants access. Organization admins receive Workspace Admin in every workspace, and organization billing members receive Workspace Billing. An administrator who wants a colleague to hold Workspace Billing cannot hand it out manually at the workspace level. The colleague inherits that role only by having the organization `billing` role.